**Plan approval requests in Claude Code agent teams**

A plan approval request is the message a teammate sends to the team lead, the main session, when it finishes planning after being spawned in plan mode. If you haven't changed that teammate's permission mode since it was spawned, Claude Code approves the plan as soon as the request arrives, and the lead does not review it. After approval, the teammate leaves plan mode and begins implementation. Claude Code gives it the lead's current permission mode, or Manual if the lead is in plan mode. Agent teams are experimental and require `CLAUDE_CODE_EXPERIMENTAL_AGENT_TEAMS=1`.